**Decision guide: matching a fund finance need to a Claude use case**

The entries below pair common needs with what Anthropic's guide "The AI investment firm" describes for them.

**If the firm has not yet chosen a first fund finance project,** the guide points to two good starting places. They are the month-end close and a shadow net asset value (NAV) calculation, which is checked against the NAV from the fund administrator.

**If the team has picked the close and wants something to build on,** Anthropic's finance plugin is the starting point that the guide names for journal entries, reconciliations, and variance analysis.

**If the question is whether the administrator's fee and carry figures match the fund documents,** the relevant use case is recalculating fees, carry, and waterfalls. It depends on having the side-letter terms and the limited partnership agreement (LPA) terms in a structured table. With that table in place, code recomputes management fees, incentive fees, and carry from the fund documents for each investor in turn. Where the results differ from the administrator's figures, Claude explains the differences.

**If the need is daily visibility into margin and cash,** the treasury use case applies. Claude tracks balances across banks, brokers, and wallets and writes a draft of the daily cash note. It also explains day-over-day margin moves and compares the financing terms that different brokers offer.